An error from `GET /v1/compliance/activities` on Claude Platform on AWS is expected when the organization has not yet set up the Compliance API; the route keeps failing until that setup is done. The route reads the Compliance API's Activity Feed, which is the organization-wide audit log and includes access transparency events. In AWS IAM, the action that authorizes this request is `ListComplianceActivities`, under the `aws-external-anthropic` prefix.